**Prompt review: asking Claude Cowork to prepare next week's meetings**

A colleague drafted this request for Claude Cowork: "Help me get ready for my meetings next week." The review below compares it with the recommended week-ahead prompt:

```
Look at my calendar for next week. For each meeting, pull the context: the last time we met, related Slack threads, attached or mentioned docs, and open items I owe them. Draft a one-paragraph agenda for each and flag the three I most need to prep for. Write it all to a single week-ahead doc for Sunday night.
```

**Comment 1: the draft names no sources.** The recommended version lists the previous meeting, related Slack threads, docs and open items owed. That list tells Claude exactly what to chase for each meeting, which makes the brief grounded rather than generic.

**Comment 2: the draft asks for no ranking.** The phrase "flag the three I most need to prep for" makes Claude commit to a priority call instead of giving every meeting equal weight.

**Comment 3: the draft leaves the output open.** Requesting a single week-ahead doc produces something to read from top to bottom on Sunday, instead of a folder of files to click through.

**Two optional improvements.** Appending "flag anything you're not confident about" shows the reader where to look first when checking the draft. Placing an example the colleague likes in the working folder, the folder that Claude is pointed at for the task, lets Claude match its structure and voice.